**Optional fields of `user.tool_result`**

`user.tool_result`, the event a client sends to report an agent-toolset tool execution on a `self_hosted` Managed Agents environment (beta, Claude API), has several optional fields beside its `tool_use_id`. `content` is an array whose items can be text, image, document or search result blocks. `is_error` is a boolean or null, and `session_thread_id` is a string or null. This abridged event sets the two scalar options:

```json
{
  "type": "user.tool_result",
  "tool_use_id": "<id of the agent.tool_use event>",
  "is_error": true,
  "session_thread_id": "sthr_..."
}
```